Mei is a product manager whose training company ships a Windows meeting app built on the Zoom Meeting SDK. Customers have asked for Mac and Linux versions, and she needs to estimate how much of the feature set can come along.

The singleton hierarchy guide in the partner-built Zoom plugin (in Anthropic's knowledge-work-plugins repository) gives her the split. It counts 35 controllers in total, a controller being the object that groups one feature domain. Of these, 15 are cross-platform and available on Windows, macOS and Linux. The other 20 are Windows-only, sit under `#if defined(WIN32)`, and are not available on other platforms.

The guide's cross-platform group includes audio, video, share, chat, recording and participants controllers. Its Windows-only list includes live streaming, Q&A, interpretation, polling and whiteboard. Mei sorts her roadmap by those lists, knowing the 20 Windows-only controllers will not carry over.